**Why the hobbies went missing**

After moving his saved context from another AI provider into Claude, architect Oleg notices a pattern. His current projects and drafting tools came through, but his dog's name and his favorite hiking trails did not.

This fits how Claude's memory is designed. It focuses on work-related topics to make Claude a more effective collaborator, so Claude may not retain imported personal details unrelated to work. Memory imports are also experimental, and Claude may not always successfully incorporate imported memories.

To add a specific detail in the new memory experience, Oleg can ask Claude in chat. He can also go to **Settings > Your Claude**, select "Manage" next to **Your memory** (or open **Settings > Memory** in the older Settings layout), and type it into the "Tell Claude what to change or remove" box.